The team behind an IT help-desk assistant calls Claude Fable 5.1 through the Claude API. Their requests carry a `fallbacks` list naming `claude-opus-5`, so that a declined request is retried on that model on the server. One engineer has begun sketching a database column that records which model replied in each ticket thread, worried that the next message will bounce back to the model that said no.

Server-side fallback, the Claude Platform feature behind the `fallbacks` field, already covers that job. It uses sticky routing to hold later turns on the model that answered. Once Claude Opus 5 has taken over a request that Claude Fable 5.1 refused, sticky routing is what keeps the rest of that ticket thread on Claude Opus 5. This matches the platform's guidance that a conversation stays with whichever model gave the answer.